Context editing strategies on the Claude API (beta) are specialist tools. They serve particular scenarios in which a developer needs finer control over precisely which content gets cleared from a conversation. They are not the default recommendation for long-running conversations: in most use cases that role belongs to server-side compaction. Server-side compaction is also generally preferred to client-side SDK compaction, the summary-based alternative that runs in the SDK.